**We're writing an automated cleanup job for old Kubernetes Secrets. What has to be on its exclusion list for a Claude Enterprise MCP tunnel?**

The list depends on the certificate option of the install:

* `tunnel-connect` stays in every case.
* `tunnel-ca` (**Your own CA**) or `tunnel-tls` (**Your own server certificate**) stays for as long as `values.yaml` names it.
* `mcp-tunnel` stays with the **Setup token** or **Your own CA** option, because it holds the certificate authority (CA) key that renews the server certificate.

The setup token's Secret, `tunnel-setup`, is different. A running install doesn't need the token, so you delete that Secret as soon as setup passes and then have an Owner revoke the token in claude.ai.